`300499` is the `type_uid` for an Anthropic Compliance API `org_security_control_attestation_updated` activity whose `action` is none of `attested`, `changed`, `renewed`, `cleared` or `lapsed`. In the mapping to Open Cybersecurity Schema Framework (OCSF) 1.6.0, such an activity gets `activity_id` `99` (Other). The handler also sets `activity_name` to the `action` value it received, so the event still shows what the action was called.